A developer adding a "summarize this sublease" button to a landlord portal has the prompt text ready and needs the Python call that sends it and hands a plain string to the web page.

Anthropic's pattern uses the Python SDK's `client.messages.create` with Claude Opus 5.6:

```python
import anthropic

client = anthropic.Anthropic()

response = client.messages.create(
    model="claude-opus-5-6",
    max_tokens=16000,
    system="You are a legal analyst specializing in real estate law, known for highly accurate and detailed summaries of sublease agreements.",
    messages=[
        {"role": "user", "content": prompt},
    ],
)

summary = next(block.text for block in response.content if block.type == "text")
```

The `system` parameter casts the model as a real estate legal analyst, and `max_tokens` is set to 16000. The variable `prompt` holds the instructions and the agreement text, sent as one user message. The last line walks the blocks in `response.content` and returns the text of the first block whose type is `"text"`, which is the summary the portal displays.